After adding a few heading rows to tidy up a company valuation workbook, a private equity associate finds that cells which worked an hour ago now show broken-reference errors. He needs to repair the sheet and avoid repeating the mistake on the next deal.

Anthropic's anthropics/financial-services repository covers this in the DCF Model Troubleshooting Guide, which belongs to the dcf-model skill of the model-builder plugin. According to the guide, #REF! errors in a discounted cash flow (DCF) model are usually caused by formulas referencing the wrong rows after headers were inserted.

The guide offers the associate two remedies: rebuild with correct row references, or start over following layout planning. For the next model, it gives a rule of prevention: "Define all row positions BEFORE writing formulas". In practice, he settles where every header and line item sits first, and only then enters formulas that point to those rows.